**Q: Should my custom permission dialog always show an "Always allow" button? Using the Claude Agent SDK in TypeScript.**

No. Check `suppressAlwaysAllowRule` first. It is an optional boolean in the `options` argument of `canUseTool`, the callback that replaces the interactive permission prompt. When it is `true`, don't offer a persistent always-allow choice for that request. The option requires Agent SDK v0.3.268 or later.

```typescript
// Inside canUseTool
const choices = options.suppressAlwaysAllowRule
  ? ["Allow once", "Deny"]
  : ["Allow once", "Always allow", "Deny"];
```

The flag describes the individual request, so read it on each call rather than deciding once for the whole session.